**What rows and columns belong in the historical income statement table of Anthropic's initiating-coverage report template?**

The table, titled Income Statement Highlights in the initiating-coverage skill's template in anthropics/financial-services, covers a 3-5 year history with amounts in $M. Its sample layout ends in an LTM (last twelve months) column:

```
                    2021    2022    2023    2024    LTM
Revenue ($M)        [X]     [X]     [X]     [X]     [X]
  Growth %          -       X%      X%      X%      X%
Gross Profit ($M)   [X]     [X]     [X]     [X]     [X]
  Margin %          X%      X%      X%      X%      X%
EBITDA ($M)         [X]     [X]     [X]     [X]     [X]
  Margin %          X%      X%      X%      X%      X%
Net Income ($M)     [X]     [X]     [X]     [X]     [X]
  Margin %          X%      X%      X%      X%      X%
FCF ($M)            [X]     [X]     [X]     [X]     [X]
```

Revenue carries a growth line, and Gross Profit, EBITDA and Net Income each carry a margin line. FCF (free cash flow) is the last row.